Every Monday at seven, Claude compiles a stock report for Ingrid, an operations coordinator, by reading spreadsheets in a folder on her laptop. Her admin has announced that the company's Claude Enterprise organization is merging Chat and Cowork, and she wonders whether she must rebuild her automation or save old sessions by hand.

When the unified Claude experience is turned on, most scheduled tasks keep running with no changes. Ingrid's task has one condition: tasks that use files or tools on a member's computer need that computer on and the Claude desktop app open. A laptop switched off over the weekend wouldn't meet it. The Computer access setting also controls whether scheduled tasks can use a linked computer. Her session history carries over, and any sessions she ran locally stay on that computer.